Upgrading a Go service from Opus 4.6 to Opus 4.7, or from Sonnet 4.6 to Sonnet 5, breaks a Claude API request that gives Claude's reasoning a token budget. On the two 4.6 models that style of thinking is deprecated. Opus 4.7+, Sonnet 5+ and Fable / Mythos 5/5.1/5.2 have removed it and answer with a 400. The replacement is adaptive thinking, where Claude sets its own amount of reasoning.

```go
adaptive := anthropic.ThinkingConfigAdaptiveParam{Display: anthropic.ThinkingConfigAdaptiveDisplaySummarized}

// in anthropic.MessageNewParams:
Thinking: anthropic.ThinkingConfigParamUnion{OfAdaptive: &adaptive},
```

The Anthropic Go SDK call to find and replace is `ThinkingConfigParamOfEnabled(budgetTokens)`.